Before adopting AI, an owner may want to work out what the business values, what it aims for and what limits it operates under, since stating these makes working with AI more effective. The same owner may also need clear objectives for bringing AI tools into operations, plus a definition of AI Fluency and a reason to care about it. All three abilities are the stated outcomes of the opening lesson in Claude Academy's course "AI Fluency for small businesses".